**Q: After `navigate`, no tabs opened or closed and only the URL changed. There's nothing to report to Claude, right?**

A changed URL is worth reporting. In the Claude API's browser use tool (`browser_toolset_20260801`), your application describes tab state in a `browser_state` content block inside the `tool_result`. For members other than the four tab-management ones (`new_tab`, `switch_tab`, `close_tab`, `list_tabs`), the block is optional, but you should send it when any of these is true:

- The set of open tabs changed.
- A different tab became active.
- A tab's title or URL changed.
- You have `state_changes` to report, such as an opened tab or a download event.

Your `navigate` call falls under the third item. When you send the block, list every open tab in `tabs`, including the ones that didn't change, because it is a full inventory and not a delta.